**My self-hosted Claude Managed Agents backup printed an error but produced a file. Good enough?**

*The `pg_dump` into `age` pipeline complained once during my pre-upgrade backup, yet a `.dump.age` file is sitting there. Can I move on to the new release?*

No. Any error at all means the backup is unusable, whether or not a file appeared. Work out what caused it, correct that, and take the backup again before continuing the upgrade. The upgrade's schema migration can't be undone, and rolling back might require restoring this backup.

Take care with the output name too. The `age` encryption tool overwrites a file that already exists, so the name you pass to `-o` has to be unused. Otherwise it replaces whatever earlier backup had that name.

Once a run finishes cleanly, you can optionally test the backup to confirm that it loads.